Two developers at a small agency each fail to reach an old client server through Claude Desktop's SSH sessions. Both see `Incompatible SSH server` and select **View details**, but the text differs, and so does the fix.

The first reads `no matching key exchange`. That text, or `SSH key exchange` under **Details** in a warning, calls for adding a key exchange method to the SSH server, or to the jump host if the text says `jump host`. The steps include updating OpenSSH and adding `ecdh-sha2-nistp521` to each `KexAlgorithms` line whose list doesn't start with a hyphen. Keep one SSH login open until a second works, and add an ECDSA key first if you sign in with a DSA key.

The second reads `no matching` followed by `cipher`. For `host key`, `cipher`, or `MAC`, ask the server's administrator to update its SSH server. After either change, quit and reopen Desktop.